`x001/234` is an example of the index form that large trees use in tile paths of the Access Transparency transparency log (beta, served by the Compliance API). The form comes from C2SP tlog-tiles, which the log's tile addressing follows exactly. The same specification supplies the grammar of `{level}` and `{index}` in `GET /v1/compliance/transparency_log/tile/{level}/{index}`, along with the `.p/{width}` suffix that requests a partial tile. The API answers `400` when `level`, `index`, or the partial-tile width is malformed.